An `if` condition in the workflow file is what currently stops unmerged code in a climbing-gym membership app from calling the Claude API. The team lead would prefer that Anthropic itself turn away any GitHub Actions run that isn't on the release branch.

The federation rule in Workload Identity Federation (WIF) can enforce that. It inspects the claims in GitHub's identity token before exchanging it for an Anthropic access token, and one of those claims is `ref`. Adding `ref` under `claims` in the rule's `match` block pins the rule to a protected branch:

```json
"match": {
  "subject_prefix": "repo:your-org/your-repo:*",
  "audience": "https://api.anthropic.com",
  "claims": {
    "ref": "refs/heads/main"
  }
}
```

With this constraint, pull-request runs and feature branches do not match the rule. A team that ships from a branch other than `main` puts its release branch in place of `refs/heads/main`.